Four hundred test cases in a Claude API eval are too many to read in full, even though the scaffolding that runs them (the harness) and the scoring code (the grader) can each be read completely. The workable approach divides the job by reach: a script checks all of the cases, a reviewer studies twenty to fifty of them closely, and for sets larger than a few hundred items a model audits each case in its own call. These are tiers 1, 2 and 3 of a case-set audit.